A turn-scoped system message is a `role: "system"` entry with `clear_at: "next_user_message"`, used in the Claude Messages API for guidance that applies to one turn. It needs `mid-conversation-system-clear-at-2026-08-21` in the `anthropic-beta` header and a model that supports mid-conversation system messages. The message is text-only: `tool_addition`, `tool_removal`, `output_config`, and `cache_control` are not permitted on it. Once cleared, it must remain in `messages` byte-for-byte on later requests.

```json
{
  "role": "system",
  "clear_at": "next_user_message",
  "content": "Keep this reply under 50 words."
}
```